**Glossary: terms for receiving Claude Managed Agents session events**

**Streaming.** Reading a session's events in real time as Server-Sent Events (SSE) from `GET /v1/sessions/{id}/events/stream`. The connection is long-lived.

**Heartbeat.** A periodic transmission from the server on the streaming connection. Its purpose is to keep that connection alive.

**Polling.** Fetching the event list from `GET /v1/sessions/{id}/events`. The call is a plain paginated GET that returns straight away. It is not a long-poll, so it does not hold the request open until something new happens.

**Webhook.** The third delivery method, in which Anthropic makes the request. It POSTs session state transitions to an HTTPS endpoint of yours, which you register in the Console. Deliveries are HMAC-signed.

**Thin payload.** The body of a webhook delivery. It contains IDs only.

**Persisted event.** An event that carries `id`, `type` and `processed_at`, the last being an ISO 8601 timestamp set when the event finishes processing.

**Preview event.** One of `event_start` and `event_delta`, used for live previews. These two exist on the stream alone, and their shape differs from that of a persisted event: they carry only the `id` of the event being previewed.

**Processed on receipt.** The handling given to three event types that a client sends: `user.define_outcome` (starts a rubric-graded iterate loop), `user.custom_tool_result` (supplies the result of a custom tool call) and `user.tool_result`. The session processes them when they arrive, so their echo already has a value in `processed_at`. Other sent events show `null` there for as long as they are queued behind earlier events.